**`claude plugin validate` and unquoted path variables**

`claude plugin validate` is the shell command that checks a Claude Code plugin. One of its warnings concerns quoting: it flags a plugin path variable, for example `${CLAUDE_PLUGIN_ROOT}`, that sits outside quotes in a shell-form command in a hooks file. Double quotes matter there because they keep a path with spaces as one word. The check has one exception, which is a hook that sets `shell` to `"powershell"`; such a hook doesn't trigger the warning.